**Q: Out of habit I quote every string in YAML. Does that change how I write backslashes in a hookify pattern?**

It does. Rules for the hookify plugin (anthropics/claude-plugins-official) keep their settings in YAML frontmatter, the block between `---` lines at the top of the markdown file. According to the plugin's writing-hookify-rules skill, a quoted string in the form `"pattern"` requires double backslashes, so the whitespace metacharacter has to be typed as `\\s`. An unquoted value needs no doubling: `pattern: \s` works as-is. The skill lists this among its escaping pitfalls and recommends unquoted patterns in YAML, as in:

```yaml
event: bash
pattern: rm\s+-rf
```